A developer of a podcast transcript search tool removed every beta name from his Python code, yet file lists from Claude Platform still come back in the old format with `has_more`.

His code calls `client.beta.files`. Earlier SDK releases send the `files-api-2025-04-14` header from that beta namespace even when no beta names are passed. Staying there drops the header only on releases that no longer send it, starting with 1.2.0 for Python. The direct fix is the stable Files API namespace:

```python
client = anthropic.Anthropic()
files = client.files.list()
```

Other SDKs have the same switch. C# and Go use `client.Files` in place of `client.Beta.Files`. Java and Rust use `client.files()` in place of `client.beta().files()`, and PHP uses `$client->files` in place of `$client->beta->files`.